**Q: We run long agent jobs with very large prompts. How much did Anthropic claim one-hour caching could save?**

Anthropic's May 22, 2025 announcement said that extended prompt caching on the Anthropic API, which offers a 1-hour time to live at an additional cost, lets customers give Claude extensive background knowledge and examples while reducing costs by up to 90% and latency by up to 85% for long prompts. Both figures are upper bounds and apply to long prompts. Anthropic said this makes it practical to build agents that maintain context over extended periods, whether they handle multi-step workflows, analyze complex documents or coordinate with other systems.